Real users phrase requests in many ways, so a developer building on the Claude API needs evidence that Claude handles the tools properly beyond a single demo prompt. Gathering it means running a range of situations, such as a request that fits one tool, a request that could fit two, and a call that returns an error, then checking that Claude's tool use was correct each time. This recommended practice is known as testing tool interactions.